**Recording prompts and responses to a specific tracer provider in Python**

Say you want the Anthropic Python SDK's spans to contain prompts and responses, and you want them handled by a particular OpenTelemetry tracer provider, the object that creates spans and passes them to an exporter. Both choices are made when the client is created:

```python
from anthropic import Anthropic
from opentelemetry.sdk.trace import TracerProvider

provider = TracerProvider()  # add your span processor and exporter to it
client = Anthropic(
    open_telemetry={"tracer_provider": provider, "traces": {"content_mode": "content"}}
)
```

The argument that holds them is `open_telemetry`, with `tracer_provider` at the top level and `content_mode` inside `traces`.